**Two representations of one tool: Java objects and JSON in the Anthropic Java SDK**

A tool is a function that Claude can ask an application to run. On the wire, a tool is a name, a JSON schema, JSON input and a JSON result. The Anthropic Java SDK's beta Messages types let a plain Java class stand in for all four.

```java
import com.fasterxml.jackson.annotation.JsonClassDescription;
import com.fasterxml.jackson.annotation.JsonPropertyDescription;

@JsonClassDescription("Get the weather in a given location")
static class GetWeather {
    @JsonPropertyDescription("The city and state, e.g. San Francisco, CA")
    public String location;

    @JsonPropertyDescription("The unit of temperature")
    public Unit unit; // an enum: CELSIUS or FAHRENHEIT

    public Weather execute() { return new Weather("37C"); }
}

static class Weather {
    public String temperature;
    public Weather(String temperature) { this.temperature = temperature; }
}
```

**Class to definition.** Public fields become parameters, and the two Jackson annotations describe the tool and each parameter. The logic lives in an ordinary method, here `execute()`. The class must be top-level or a `static` nested class. Its simple name, rewritten from camel case as lowercase snake case, is the tool name, so Claude's calls carry `get_weather`. Adding `@JsonTypeName` overrides that with a value the SDK takes verbatim.

**Definition under inspection.** `addTool(GetWeather.class)` on the beta `MessageCreateParams` builder checks the derived schema locally by default. Constructs such as `minimum`, `pattern`, `default` or a `Map` field cause an `IllegalArgumentException`. The rules resemble the JSON Schema subset that the API supports without matching it exactly.

**JSON to object.** When a call arrives as a `BetaToolUseBlock`, `toolUseBlock.input(GetWeather.class)` parses its parameters into a populated `GetWeather`.

**Object to JSON.** The `Weather` that `execute()` returns goes back through `BetaToolResultBlockParam.Builder.contentAsJson(Object)`.